# Troubleshooting: a Claude Code skill or custom command is missing from the `/` menu

**Symptom.** You added a skill (a directory holding a `SKILL.md` file) or a custom command (a file under `.claude/commands/`), and Claude Code's `/` menu doesn't list it. Or the menu doesn't show the `name` you set in the skill's frontmatter.

**First check: the name.** Claude Code refuses a command name or frontmatter `name` containing characters such as these:

- a zero-width space or a control character
- a private-use or unassigned character, for instance an icon-font glyph
- a character that changes the direction of surrounding text
- any blank except one plain space between words: a no-break space, two consecutive spaces, or a space at the start or end
- `<` or `>`

**Find the refused name.** Launch Claude Code from your shell with `claude --debug`, then search the debug log for `[names]`. Interactive sessions also display a startup notice saying that names were refused.

**Fix it according to where the characters are.**

| Location | What happens | Fix |
| :- | :- | :- |
| Skill directory name or command file name | The skill or command doesn't load | Rename the folder or file without the characters |
| Folder in a plugin's `skills/` directory or in its manifest's `skills` paths | The skill loads, and the characters turn into hyphens in its command name | Type the command with the hyphens |
| Frontmatter `name` only | The skill loads, but the menu omits the `name` value and typing it doesn't invoke the skill | Remove the characters from the `name:` line |

**Apply the change.** Restart the session after a rename or a `name:` edit. The restart isn't needed when the file is in a directory Claude Code watches for changes.